**Q: I've been reading the RFQ chain in the Claude for Manufacturing plugin, and it looks like cost history gets pulled before any CAD model is built. That ordering is deliberate, right?**

Yes, the `rfq-to-quote` skill says so outright: step 6 "runs before the design step on purpose." Step 6 collects cost history, comparables, routings and operation actuals, while step 7 is the design step that builds an internal estimating model in Autodesk Fusion. The reason for the order is that existing records change the model's role. Where a line has a routing for the current revision, or actuals that can be trusted, the model serves as a cross-check and is not the basis of the quote.